**`data/own-ca`: where tunnel setup reads your CA**

`data/own-ca` holds `ca.crt` and `ca.key` when a Claude Enterprise MCP tunnel on Docker Compose uses your own CA. In `docker-compose.yaml`, replace the `setup` service's `--register-ca` line with `--ca-dir=/data/own-ca`, then run this from the deployment directory:

```bash
sudo install -d -m 0700 -o 65532 -g 65532 data/own-ca &&
  sudo install -m 0400 -o 65532 -g 65532 /path/to/ca.crt /path/to/ca.key data/own-ca/ &&
  docker compose run --rm -T setup
```

Afterward, move the original `ca.key` to your secrets manager, or delete your working copy if you reused a CA. The copy in `data/own-ca` stays, because setup reads it.